Claude Sonnet 5.5, requested with the ID `claude-sonnet-5-5`, went live on September 28, 2026. At launch it was offered through the Claude API, Claude in Amazon Bedrock, Claude Platform on AWS, Claude Models on Google Cloud (Google managed), and Claude in Microsoft Foundry. Two days afterward, on September 30, 2026, Anthropic deprecated Claude Sonnet 4.5 and named Claude Sonnet 5.5 as the model to migrate to.